After a dozen prompts, a user of Diego's Claude Code setup command spots one wrong value and has no way to correct it short of quitting. Diego, a freelance developer, wants a last checkpoint. The Build Configuration Incrementally pattern in the interactive-commands reference of the plugin-dev command-development skill (anthropics/claude-plugins-official) gathers settings in phases and closes with Phase 4, Final Review. There the example slash command presents the complete configuration and asks for confirmation with AskUserQuestion, the tool that puts choices to the user during a command:

```markdown
Question: "Is this configuration correct?"
Options:
  - Yes (Save and apply)
  - No (Start over)
  - Modify (Edit specific settings)
```

Yes saves the configuration and applies it, No starts the setup over, and Modify lets the user edit specific settings. The third option covers Diego's user, who needs to change a single value.